**Q: What exactly happens if I stop users from adding plugin marketplaces in Claude Desktop on 3P? Are the ones they added lost for good?**

They are hidden, and they come back. The boolean `userPluginMarketplacesEnabled`, available in Claude Desktop on 3P (third-party mode) since version 1.37937.0, lets users add plugin marketplaces. When it is off, the app hides the marketplaces that your organization did not add and normally does not load their plugins. Turning the key back on restores those marketplaces.

Off normally also stops plugins in skills folders, along with their hooks and servers, and /plugin-authoring. The key applies only while the app runs in third-party mode, and it does not limit Claude Code in a terminal.